Anthropic's `legal-clinic` plugin for law school clinics (repository anthropics/claude-for-legal) can work with Clio, a case management system, and with document storage in Google Drive, SharePoint or Box. These integrations are optional. Its `cold-start-interview` skill states that the core features work with local file access alone: intake, draft, client letter, research-start, deadlines, semester handoff and supervisor review. Features that need a connector the clinic lacks "fall back to manual gracefully instead of failing silently."